**`thinking-binding-controls-2026-08-01`: four losses recorded, one not**

`thinking-binding-controls-2026-08-01`, sent in the Claude API's `anthropic-beta` header, makes most silent losses of Claude's earlier reasoning visible on models with preserved thinking. With it, an entry is left when reasoning is lost through:

- `"drop_block"`, the `prefix_mismatch_behavior` value that drops invalid thinking blocks
- a batch item
- a model switch
- a move to another account

Code that sends no thinking back also loses reasoning without an error, and it leaves no entry. To catch that case, inspect your requests for `thinking` blocks.